Before adding logic for declined requests, a Claude Platform developer can check the model ID in use. Haiku has a single match, `claude-haiku-5-5`, and Sonnet has `claude-sonnet-5-5` and `claude-sonnet-5-6`. The Opus matches are `claude-opus-5`, `claude-opus-5-5` and `claude-opus-5-6`. Mythos matches on `claude-mythos-5`, `claude-mythos-5-1` and `claude-mythos-5-2`, while Fable matches on `claude-fable-5`, `claude-fable-5-1` and `claude-fable-5-2`. These twelve IDs are the supported models for refusals and fallback, where a safety classifier declines a request and another model is asked.